**How do I tell the Compliance API's "server busy reading large transcripts" response from a real rate limit? I was going to regex the message.**

Skip the regex, because the message text might be reworded. Status and type can't separate them either: this error uses HTTP 429 and `error.type` of `rate_limit_error`, exactly as the rate-limit responses do.

Check `error.details.error_code` instead. The value `transcript_read_server_busy` marks the busy-server condition, which only the local session messages endpoint returns and which says nothing about your request budgets. In Python, with the JSON response parsed into `body`:

```python
details = body["error"].get("details") or {}
busy = details.get("error_code") == "transcript_read_server_busy"
```